Retry logic in a game-dialogue generator keeps hammering the same studio's requests, which are refused while every other studio's succeed. The generator serves indie studios through Claude Models on Google Cloud (Google managed) and, for some customers, Amazon Bedrock. Each request carries the studio's user profile ID, which attributes it to that end customer. The ID is well formed, and the project sending it is linked.

One cause worth checking is enforcement. Both Claude Models on Google Cloud (Google managed) and Amazon Bedrock can refuse requests for a user profile that has an open restriction or ban. The developer should look at that studio's profile in the organization that created it. If the profiles were created on Claude Platform on AWS rather than the Claude API, its enforcement fields don't always report restrictions or bans, so an empty field there doesn't rule this out.